If the `model` field of a Messages API request holds `claude-sonnet-5-5` or `claude-sonnet-5-6`, the API can retry a refusal on another model in the same call. It can do so for `claude-opus-5`, `claude-opus-5-5` and `claude-opus-5-6` too. These IDs stand for Claude Sonnet 5.5 and 5.6 and Claude Opus 5, 5.5 and 5.6, the Sonnet and Opus models listed for server-side fallback. The feature has beta status on the Claude API and on Claude Models on Google Cloud (Anthropic managed).